**Pull request description: repair the `search_knowledge_base` tool handler (Python, Claude Messages API)**

*Context.* Our parts inventory changes through the day, so we use tool-based search: Claude calls a custom tool and the handler answers with `search_result` blocks inside a `tool_result`. That method is the one suited to real-time searches and dynamic RAG (retrieval-augmented generation).

*New handler.*

```python
def build_tool_content(hits, note):
    if not hits:
        return [{"type": "text", "text": "No results found."}]
    results = [
        {
            "type": "search_result",
            "source": hit["permanent_url"],
            "title": hit["title"],
            "content": [{"type": "text", "text": hit["body"]}],
            "citations": {"enabled": True},
        }
        for hit in hits[:5]
    ]
    results[0]["content"].append({"type": "text", "text": note})
    return results
```

*What changed and why.*

- **Stock note relocated.** The old handler appended the note as a standalone text block after the results. The API answers that with a validation error, since a `tool_result` array containing a `search_result` accepts no other block type. The note now lives in the first result's `content` array, which makes it citable too.
- **No exception on zero hits.** The handler returns one plain text block describing the outcome. No `search_result` block is present in that case, so the mixing rule does not apply. The conversation continues, and the model (`claude-opus-5-6` in our service) explains the empty result to the user. A failed search should be reported the same way, with wording that says the search failed.
- **Fewer results.** We used to return every match. Sending only the most relevant ones guards against context overflow. Five is our own choice for ranked hits, not a platform limit.
- **Stable sources.** Some records used session links and others used bare IDs. All now use a clear, permanent URL in one format, as recommended for `source` throughout an application.